**How many criteria belong in a first-draft rubric for `user.define_outcome`, and what should they cover?**

For a Claude Managed Agents (beta) outcome, write 5-10 concrete criteria spanning three areas: the artifact's format, its required content and its quality floor. The grader scores each one independently, so keep them explicit. This Python example has five criteria for a price-list task and is commented as a starter:

```python
# Starter rubric - tune before relying on it
RUBRIC_MD = """
## Format
- Output is a CSV with a header row
- CSV has a numeric `price` column
## Required content
- Every row has a product name
- Every product named in the task appears
## Quality floor
- No duplicate rows
"""
```

Pass it in the event as `"rubric": {"type": "text", "content": RUBRIC_MD}`.